Tomás has given his Claude apps gateway container permission to call Amazon Bedrock. He now asks what downloads the image and hands the container its passwords at startup, since that role grants nothing else.

On ECS, a second role does that job: the execution role, which the ECS agent itself uses to pull the image from ECR and inject Secrets Manager values. Anthropic's AWS example of the gateway, the private endpoint that Claude Code users sign in to, calls it `claude-gateway-execution`:

```bash
aws iam create-role --role-name claude-gateway-execution \
  --assume-role-policy-document file://ecs-trust.json
aws iam attach-role-policy --role-name claude-gateway-execution \
  --policy-arn arn:aws:iam::aws:policy/service-role/AmazonECSTaskExecutionRolePolicy
```

Here `ecs-trust.json` lets `ecs-tasks.amazonaws.com` assume the role. Tomás then adds a policy allowing `secretsmanager:GetSecretValue` and `secretsmanager:DescribeSecret` on three secrets: `gateway-jwt-secret`, `gateway-oidc-client-secret` and `gateway-postgres-url`. EKS deployments use an IRSA role in place of the two ECS roles. The example is meant for adapting and is not a supported production deployment.